**Briefing: "Getting more out of the Claude Platform" at Code with Claude**

"Getting more out of the Claude Platform" was a session at Code with Claude. Anthropic billed it with a three-part line: "Cut cost, manage context, boost intelligence." The stated aim was to show attendees how to put Anthropic's latest platform capabilities to work, and the format was live demos. The session's page on claude.com offers a recording.

Anthropic's description of the session named five capabilities, in this order:

1. **Prompt caching.** The demos were meant to show attendees "what great prompt caching looks like."
2. **Tool search.** This was the first of three capabilities presented for keeping context lean.
3. **Programmatic tool calling.** This was the second capability in that group.
4. **Compaction.** This completed the group of three.
5. **The advisor strategy.** Anthropic presented it as a way to get "a cost-effective intelligence boost."

The three context capabilities came with a specific scope. Tool search, programmatic tool calling and compaction were introduced as ways to keep context lean for long-running agents, so the goal of managing context was framed around that kind of workload.

The advisor strategy touched two of the session's goals at once. Its purpose was to raise intelligence, and Anthropic's wording attached a cost condition to that purpose by calling the boost cost-effective.